While writing an inventory script for a craft-supplies wholesaler, a developer pastes an AWS KMS key ARN, colons and slash included, straight into a request path to look up how that key is recorded on Claude Platform on AWS.

In the external key routes, `{id}` is the URL-encoded KMS key ARN, so the script has to encode the ARN first. These routes work on customer-managed encryption key (CMEK) registrations, the organization's record of registered KMS key ARNs. Three IAM actions apply here:

```text
ListKeys   GET  /v1/organizations/external_keys
GetKey     GET  /v1/organizations/external_keys/{id}
UpdateKey  POST /v1/organizations/external_keys/{id}
```

An inventory that only reads needs `ListKeys` and `GetKey`. `UpdateKey` is added if the script also edits a registration, and it does not alter the key in AWS KMS. All three are account-scoped, so the policy uses `Resource: "*"`.